# Decision guide: is a Claude Code session task enough, or do you need another scheduler?

Session-scoped scheduled tasks, created with `/loop` or by asking Claude, run inside a Claude Code session. Three questions show whether they fit a job.

**Will the session stay up?** These tasks fire only when Claude Code is both running and idle. A closed terminal or an exited session stops them. If the terminal is the only obstacle, background the session: `/loop` tasks move to a background session, which continues without a terminal.

**How long must the job last?** A recurring session task has a lifetime of 30 days from creation. At expiry it runs once more, provided the session is still running, and then removes itself. You can extend the work by cancelling and recreating the task before it expires. The version matters too: before Claude Code v2.1.330 the limit was 7 days, and fixed-interval loops and other recurring tasks created on those versions still expire after 7 days.

**Does it have to run unattended?** For cron-driven automation with nobody minding a session, pick one of these instead:

| Need | Choice | How it runs |
| :- | :- | :- |
| Work that doesn't depend on your machine | Cloud scheduled tasks | In the cloud, on a schedule, via API call, or on GitHub events |
| A job that belongs in CI | GitHub Actions | With a `schedule` trigger |
| A job on your own computer | Desktop scheduled tasks | Locally on your machine |

Polling a deployment for an afternoon suits `/loop`. A weekly report that should continue for months outlives the 30-day limit, so a cloud scheduled task or a Desktop scheduled task spares you the repeated recreation.